PR Steward, which a Claude organization turns on per GitHub repository, pushes commits to pull requests to address review feedback and attempts to fix failing checks and resolve merge conflicts. Its rollout happens in stages. A repository begins on **Manual (@claude steward)**, where people ask for PR Steward themselves, and moves to **On** when PR Steward's fixes match what your reviewers would do. Every repository added afterward needs branch rules that require reviews first. After that, add the repository on the **Claude Ship** page, turn on PR Steward for it, and test PR Steward there.